An earnings release older than 3 months counts as the wrong quarter, and the required response is to search again rather than proceed. Only when the calculation shows the release date lies within the last 3 months of today's date may Claude continue. This date test is set out in `workflow.md`, the workflow reference of the earnings-analysis skill in the earnings-reviewer agent plugin of anthropics/financial-services.